**Vault and credential: container and item**

Vault and credential are the two levels at which Claude Managed Agents (beta) organizes secrets. The vault is the container: it lives under `/v1/vaults` and is the object attached to sessions through `vault_ids`. The credential is a single secret inside that container, and its path is nested beneath the vault's path, so both IDs are needed to address it.

```
/v1/vaults/{vault_id}
/v1/vaults/{vault_id}/credentials/{credential_id}
```